**Which certificate gives the old fingerprint, `tls.crt` or `ca.crt`?**

The value to record identifies the signer, not the server certificate itself. On a Claude Enterprise MCP tunnel where you supplied the server certificate, `tls.crt` is the deployed server certificate, and a certificate authority (CA) signed it. To begin replacing that CA, locate its own certificate file, `ca.crt`, and keep its SHA-256 fingerprint in your records. This is the step named "Record the old CA's fingerprint", and the procedure ends by revoking the CA with that fingerprint under **Certificates**.